Per-request settings in a genealogy research assistant on Claude Haiku 5.5 vary from turn to turn, and its storage layer sometimes returns one turn as two messages. The developer is listing which differences could invalidate Claude's earlier reasoning.

Neither belongs on the list. Claude Haiku 5.5 has preserved thinking, whose conversation check ignores request parameters outside `system`, `tools` and `messages`. The prefix comparison, which the migration script `prefix_diff.py` reproduces, also ignores one turn split into several messages and the `thinking` blocks themselves.

Two separate rules remain. Thinking blocks have their own chain rule: those kept must be a contiguous window of the original sequence, so a gap in the middle or a reorder fails, shown by the script as `CHAIN-BREAK`. A separate model check also decides whether the current model can read a block at all, which matters when switching models mid-conversation.